**Does an access token win over an API key when both are in the environment? I figured the admin credential would take priority for customer-managed key setup on Claude Platform.**

It's the other way around. When `ANTHROPIC_API_KEY` and `ANTHROPIC_AUTH_TOKEN` are both set, the client you build with `anthropic.Anthropic()` in the Python SDK sends the API key. Switching to the `ant` CLI changes nothing, because it makes the same choice. The Admin API calls for a customer-managed encryption key (CMEK) need an access token with the `org:admin` scope, so put that token in `ANTHROPIC_AUTH_TOKEN` and remove the API key variable before running them:

```bash
export ANTHROPIC_AUTH_TOKEN="<your-access-token>"
unset ANTHROPIC_API_KEY
```